Investigating an outage, site reliability engineer Victor wants his agent to look at only the later part of a long log file, from line 500 onward. The `read` tool in the `agent_toolset_20260401` toolset of Anthropic's beta Managed Agents API has an optional input for this, `view_range`.

It is an array of exactly two numbers, `[start_line, end_line]`. The range is 1-indexed, so the first line is line 1, and inclusive, so both endpoints are returned. An `end_line` of 0 or a negative number means "to end of file":

```json
{
  "file_path": "server.log",
  "view_range": [500, 0]
}
```

This reads from line 500 through the last line. A range of `[500, 520]` would return lines 500 to 520. When `view_range` is omitted, the entire file is returned.